Apps Script, Google's lightweight development platform, was the basis of one of Jared Sires's first experiments with Claude while he was an account executive at Anthropic. Using Apps Script and Claude, he pulled product usage data from internal systems and had Claude rank his accounts each morning by how fast they were growing. With 700 accounts in his book, the ranking helped him decide where to spend his outbound time, according to Anthropic's June 5, 2026 profile of him.